Before Claude sends a single message or makes a booking in a Supersei workspace, the user is shown the exact text or the exact slot. Bulk actions carry a different check: they begin as drafts and require a confirmed count. These safeguards are claimed by the Claude marketplace listing for Supersei CRM, the connector for the Supersei sales CRM.